The general counsel of a small device manufacturer dislikes shortcuts. Even for a modest unpaid bill, he wants every question asked before a letter goes out, and he wonders whether his tool will decide a small matter deserves less.

In the litigation-legal plugin of Anthropic's claude-for-legal repository, the demand-intake skill runs an adaptive intake. Eight core questions are always asked. A further strategic block, which covers topics such as leverage and privilege filters, is added if the demand is material or if the user passes the `--full` flag.

So a non-material demand could receive only the core eight by default. To prevent that, he adds the flag:

```
/demand-intake [title] --full
```

The flag runs the complete intake regardless of materiality heuristics, and the skill describes it as being "for counsel who wants thorough every time."